Listing, querying, deleting and getting metadata are the four actions on data sources that appear among the tool names of Tableau's connector in the Claude marketplace. Listing corresponds to `list-datasources`, querying to `query-datasource`, deletion to `delete-datasource` and metadata to `get-datasource-metadata`. These four data source tools all belong to the Tableau plugin for Claude.